**Briefing for plant managers: reading a report that ran overnight**

The daily-production-report skill in the Claude for Manufacturing plugin is built to run unattended overnight, when no one is available to answer questions. Its instructions make gaps visible on the page, and four of them affect how the report should be read.

**A freshness warning sits near the top.** The skill has Claude check each row's `as_of` value and the data quality report produced by `data-consolidate`, the skill that assembles the plant's consolidated dataset. A missing export from last night is announced directly beneath any safety block. Safety-flagged records always come first, ahead of any note about data age.

**Old data is never passed off as new.** The skill regards a report on stale data as worse than none, since people believe it and act on it, and it forbids silently reusing yesterday's data. Where an input's timestamps are later than now, that input is flagged `future_timestamp`, its dates are described as untrustworthy, and no age is shown for it.

**Some output variances may be provisional.** When the plan and the output export spell a part number differently and the match has not been approved, an attended run asks for a yes. An unattended run cannot, so it carries the provisional output-against-plan table and lists each normalization as "proposed, awaiting approval."

**Dollar figures come with limits.** Scrap is multiplied by standard cost and downtime by the plant's configured cost-per-hour, because a dollar amount registers in a production meeting where a bare scrap count does not. The scrap figure is labelled an estimate at standard cost, meaning exposure rather than a booked loss. If the plant has no downtime rate, downtime dollars are reported as unknown and never as $0.